Setting up a Node.js project for a Zoom chatbot takes three npm packages, express, dotenv and node-fetch, in the example from the partner-built Zoom plugin for Claude (repository anthropics/knowledge-work-plugins).

```bash
mkdir my-zoom-chatbot
cd my-zoom-chatbot
npm init -y
npm install express dotenv node-fetch
```

The developer then fills in `server.js`, `routes/webhook.js`, and the utilities `utils/auth.js`, `utils/chatbot.js` and `utils/validation.js`. Next to them sit `.env`, `.env.example` and `package.json`. This layout comes from the guide "Chatbot Setup - Complete Working Example."